**Q: When I hand `MerchantAgent` in anthropics/commerce-agents a custom `client`, I take it that memory extraction and analysis go through it too, not only the chat turns?**

That's correct: every call uses the client you pass, for `MerchantAgent` and `ShoppingAgent` alike. This covers the turn loop, which calls `messages.stream`, or `beta.messages.stream` when server-side clearing of tool results is on. It also covers memory extraction and the analysis delegate (`messages.create`). Any async client in the `anthropic` package fits. One typing detail applies: the parameter is annotated `AsyncAnthropic`, so a type checker needs a `cast` for platform classes such as `AsyncAnthropicVertex` or `AsyncAnthropicFoundry`. Since all three model fields go through the same client, all three must exist on the platform it targets.